**Q: A colleague told me Claude has connectors for other legal AI tools like Harvey, and for everyday apps like Slack too. Is she right?**

She is. Connectors give Claude access to a specific data source, and Anthropic's guide to Claude for the legal industry includes both names among the connectors most relevant to legal organizations.

Harvey sits under legal AI assistants, skills and expert network, along with Legora, LawVu and SolveAI. Slack sits under productivity and collaboration, along with Asana, Google Workspace, Microsoft 365 and SharePoint. The guide also has a public service category, which lists Free Law Project, Courtroom5, Descrybe and Boardwise.